A privacy lawyer notices that the assessment she is about to write will closely resemble several she has already finished, yet she must rebuild the format again. Anthropic's legal team found writing privacy impact assessments (PIAs) from scratch tedious for the same reason, and its December 2025 account describes a two-part setup. First, MCP (Model Context Protocol) servers connect Claude to a Google Drive folder of previous PIAs. Second, a Skill, a file of instructions that Claude reads depending on the task, instructs Claude on format and concerns. With both in place, a lawyer can ask Claude to write a new PIA based on the earlier ones. Mark Pike of Anthropic says Claude reads that context and uses the skill "to create a new template."